No Approved End Customer's data or activity may reach a Program Model invocation made for another Approved End Customer, nor may it affect an Output or deliverable provided to that other customer. A constrained product offered at Specialized Access through the Cyber Verification Program has to be built so that each end customer's data stays apart from everyone else's. The Anthropic Cyber Defender Program Requirements (version 1.0, effective November 16, 2026) call this control tenant isolation, and their access tier summary lists it as "Customer data kept separate."